# Review: an onboarding note on bug reports in the Claude Code VS Code extension

A teammate drafted this paragraph for new users of the Claude Code extension in VS Code:

> Found a bug? Pick **Report a problem** from the command menu. It is always there. Submitting always sends the report to Anthropic, and if it gets saved to disk instead, it uploads later.

The review found three errors and one omission.

**"It is always there."** The entry disappears from the command menu, opened by clicking `/` in the prompt box, when an organization's policy turns product feedback off. Reporting also needs Claude Code v2.1.229 or later.

**"Submitting always sends the report."** Claude Code sends it to Anthropic when the user is signed in to Anthropic on a first-party connection. Someone on a third-party provider, or lacking Anthropic credentials, sends nothing by submitting.

**"It uploads later."** A report saved as an archive under `~/.claude/feedback-bundles/` (Claude Code v2.1.284 or later) isn't delivered automatically. The user passes it to their Anthropic account representative or attaches it to a support request.

**Omission.** Readers who miss the menu entry may try `/bug` or `/feedback`. Under a policy that disables feedback, those commands don't open the report either. They display `Feedback is turned off by your organization's policy or this environment's settings.`

Suggested rewrite:

> Pick **Report a problem** from the command menu (v2.1.229 or later). Signed in to Anthropic on a first-party connection, your report goes to Anthropic. If it is saved locally, send the archive to your Anthropic account representative or attach it to a support request. If policy disables feedback, the entry is hidden and `/bug` and `/feedback` show a notice.